The enterprise admin guide and the rollout playbook are the two recommended starting points for rolling Claude Cowork out to an organization. They are aimed at admins and IT teams. Claude Cowork is Anthropic's product for handing off multi-step work to Claude, where a person briefs Claude on a task, steps away, and reviews the results afterward.